**`gen_ai.usage.input_tokens` and `gen_ai.usage.output_tokens` on API spans**

`gen_ai.usage.input_tokens` and `gen_ai.usage.output_tokens` report token usage on Claude OpenTelemetry spans. A single Claude API request can have its tokens on several spans, so these attributes should be summed only on specific ones. Among spans emitted by the API, sum them on `anthropic.model_request`, `anthropic.compaction`, and `anthropic.session.outcome_evaluation`. Leave other API spans, such as the `anthropic.messages.create` server span, out of the sum so that each token is counted once.